**Q: We're moving our Claude agent's requests from the regular Messages API into batch processing. Will the async tool pattern, where we reply "running" and send the outcome later, carry over?**

It won't. In batch processing, a `tool_result` block can't have a `status` field at all. Async tools depend on answering a call with `status: "running"` and sending a late result afterward, so that pattern is unavailable in a batch. The restriction is on the field itself, which means `"completed"` and `"failed"` are excluded too. For batched requests, let the tool finish and send an ordinary result without `status`; a block with neither `status` nor `is_error` means that the call has ended.